A doctoral student named Tomás keeps an old export of compound data on his laptop. His supervisor asks whether it is current and how much ground it covers, and he cannot answer either question with confidence.

He can stop relying on the export by using the ChEMBL connector in Claude, which connects Claude to the most recent version of ChEMBL. ChEMBL is an open-access drug discovery database maintained by the European Bioinformatics Institute (EMBL-EBI). It holds over 2 million bioactive compounds, 15+ million activity measurements, and data from 76,000+ scientific publications. That scale makes it useful for computational drug discovery, target identification, and pharmaceutical research. Tomás turns it on under Settings > Connectors in Claude by finding "ChEMBL" and clicking "Connect".